**When to ask a user to sign in again**

Carlos runs a small bookkeeping service whose agent reads clients' invoices through an MCP server. Whenever anything fails, he emails the client a "please reconnect" message, and some of those emails turn out to be unnecessary.

He can check first with the Claude API beta endpoint `mcp_oauth_validate`, which live-probes an MCP OAuth credential stored in a vault. A `status` of `"invalid"` covers two cases: the probe reached the MCP server and the server rejected the credential, or no access token is stored at all. If a refresh was tried, it did not recover the credential. Usually the end user needs to authorize again.

Carlos now sends the reconnect email on `"invalid"`. A network error can produce `"unknown"` instead, and that verdict calls for validating the credential again.